A wholesale bakery's MCP gateway can't tell the delivery agent from the recipe-costing agent, since both present the same stored key. On self-hosted Claude Managed Agents, with the `agent_identity` issuer already set up, an agent can authenticate with an agent token instead: a short-lived JSON Web Token that the server signs to name that agent. Add `auth` to the agent's MCP server entry:

```yaml
mcp_servers:
  - type: url
    name: tickets
    url: https://mcp-gateway.example.com/tickets
    auth:
      type: agent_token
      audience: https://mcp-gateway.example.com
```

The server then sends `Authorization: Bearer <token>` in place of a vault credential. The gateway should be ready to accept the agent's tokens first, or calls can fail.

Anyone holding the token can act as the agent at that audience until it expires, so the bakery should send it only to MCP servers whose operator it trusts.